**Claude needs to call a filesystem MCP server that my app launches as a subprocess over stdio. What URL do I put in the Messages API request for that?**

There is no URL to put there, because that request parameter is the wrong fit. `mcp_servers` belongs to the MCP connector (beta), which lets the Messages API reach Model Context Protocol (MCP) servers without an MCP client. It is meant for remote servers accessible by URL, in cases where you only need their tools.

A local stdio server calls for the Anthropic SDK's client-side MCP helpers. Your app opens the connection itself with an MCP SDK, and the helpers convert what the server returns into Claude API types. In Python, install them with `pip install "anthropic[mcp]"` (Python 3.10 or later) and convert each tool with `async_mcp_tool(tool, mcp_client)`.